Next month a law publisher will tighten the default access for a whole collection of company plugins. One citation-checking plugin must keep today's access, and the developer scripting the change wonders how to exempt it.

In the Plugins API, an organization-owned plugin inherits its marketplace's default installation setting until it holds an organization-wide setting of its own. Write one with `POST /v1/organizations/plugins/{plugin_id}/installation_settings/organization` (scope `write:plugins`), giving the current value as `installation_preference`. Inheritance stops even when that value equals the default: `organization_installation_preference_inherited` becomes `false`, and later changes to the default no longer reach the plugin.

The same effect catches scripts that write the default "just to be explicit". To inherit again, remove the organization-wide setting with `DELETE` on the same path; group settings are unaffected.

An Enterprise Admin API key is required. The API covers Claude Enterprise organizations only, not Claude Console organizations or those with HIPAA readiness enabled.